**Q: Before an initiating-coverage report goes out, what is Claude told to verify about the links and the numbers?**

For links, Task 5 (Report Assembly) of the initiating-coverage skill tells Claude to make all citations clickable hyperlinks rather than plain-text URLs, and to test multiple links to confirm that they work. For numbers, every figure in the report is to be verified against the Excel financial model and must match it exactly. The reference, which sits in the equity-research plugin of Anthropic's anthropics/financial-services GitHub repository, lists skipping verification as a pitfall and states that the "Quality check is NOT optional".